**Which credential type do I choose in Claude Tag's custom connector form for our GitHub repos? I was going to use a token as Bearer.**

Skip the custom connector for this one. To give Claude Tag access to GitHub repositories, use the Claude GitHub App rather than a credential type from the custom connector form, whether that's Bearer, one of the OAuth 2.0 types, or any of the others.

Custom connectors in Claude Tag are meant for services with an HTTP API that don't appear in the **Add a connector** list. GitHub repositories have their own setup, Configure GitHub access, which goes through the Claude GitHub App.